Hannah runs a tutoring service whose sessions use nothing from S3. One of her calls paused and then came back as a failure, though a friend whose sessions use S3 files says his calls return without waiting.

Both experiences match the beta Bedrock API in the Claude Platform docs. In a session with no S3 resource and no S3 skills folder, two requests can wait for the session's sandbox and fail if it does not start:

```
POST /anthropic/v1/sessions                       (with initial_events)
POST /anthropic/v1/sessions/{session_id}/events
```

The first is Create Session when it carries `initial_events`, and the second is Send Events. Hannah's code should allow for the wait and handle the failure. Her friend's sessions, with an `s3_mount` or `s3_object` resource, do not wait for the sandbox.